Reliability, inventory, R&D and pricing were the four business levers one roofing manufacturer selected for AI, chosen for having the biggest payback. Pricing was still ahead when its CEO spoke with Anthropic; he named it as the next destination. Behind the selection was his view, learned from the company's Columbus, Kansas, plant, that AI pays off in the processes running the business more than in office tasks like emails and report summaries. The view belongs to David Humphreys, and the company is TAMKO Building Products.